A desktop administrator is preparing laptops for a finance team that handles large workbooks with the Claude add-in. The machines run 64-bit Windows, but the standard image still installs the 32-bit edition of Office. He needs to decide whether to change it.

For this team he should deploy 64-bit Office. On 64-bit Windows, 32-bit Excel can use up to 4 GB of memory. Claude for M365 does its work inside the Excel app, so that ceiling is one of the limits to know, and 64-bit Office is the choice for large workbooks.

He can also advise the team to close files they are not working in. When a computer is short of CPU or memory, waits grow and Excel can stall or crash.